**Q: Where does my MCP client say that it supports client credentials?**

In its per-request capabilities. A Model Context Protocol (MCP) client that uses the OAuth Client Credentials extension, the machine-to-machine authentication extension, must declare support inside `params._meta` of the JSON-RPC request. Under the key `io.modelcontextprotocol/clientCapabilities`, add an `extensions` object that lists the extension's identifier with an empty object as its value:

```jsonc
{
  "jsonrpc": "2.0",
  "id": 1,
  "method": "...",
  "params": {
    // Other fields...
    "_meta": {
      // Other fields...
      "io.modelcontextprotocol/clientCapabilities": {
        "extensions": {
          "io.modelcontextprotocol/oauth-client-credentials": {},
        },
      },
    },
  },
}
```

The client must also obtain an access token, include it in requests and handle token refresh.